Claude Haiku 4.5 and Claude Haiku 5.5 are priced differently in structure for prompt caching. Haiku 4.5 has one set of rates per million tokens: $1 base input, $1.25 for 5-minute cache writes, $2 for 1-hour writes, $0.10 for cache hits and $5 output. Haiku 5.5 has two tiers. For prompts up to 100,000 tokens, hits cost $0.01, 5-minute writes $0.125 and 1-hour writes $0.20. For prompts over 100,000 tokens, those become $0.05, $0.625 and $1.